Snow is melting, and a ski resort wants a lift supervisor off the winter operations team in Claude Enterprise. He starts on the summer trails in May, so removing him from the organization and inviting him again would be wasted effort.

The Admin API can remove him from the group alone, leaving his organization membership intact. In Python, with an Enterprise Admin API key carrying `write:rbac_groups`:

```python
client = anthropic.Anthropic()

removed_member = client.beta.organization.rbac_groups.members.remove(
    "user_01AbCdEfGhIjKlMnOpQrSt", rbac_group_id="rbac_group_01UvWxYzAbCdEfGhIjKlMn"
)
```

Argument order deserves care. `members.remove` takes the user ID positionally and the group as a keyword, whereas `members.add` and `members.list` take the group ID first. The response contains `rbac_group_id`, `user_id` and `type: "rbac_group_member_deleted"`. A user outside the group produces a 404, and a `scim` group, managed by the identity provider, produces a 400.